**We deploy self-hosted Claude Managed Agents on different clouds for different teams. Cheat sheet for pointing the file store at each one?**

All three cloud file stores for the Files API need `store.backend: postgres`. Set `files.store.backend`, then the matching location keys:

| Backend | Location settings |
| --- | --- |
| `azure` | `files.store.azure.account` (storage account), `files.store.azure.container` (container in it) |
| `gcs` | `files.store.gcs.bucket` |
| `s3` | `files.store.s3.bucket`, `files.store.s3.region` |

Only the S3 region has a default: it takes the value of `AWS_REGION`. If that variable isn't set, `files.store.s3.region` is required. Keep credentials out of the settings file. The server reads them from environment variables or from the identity that your cloud attaches to the host.